The `always_ask` permission policy doesn't produce a prompt for every `bash` call in self-hosted Claude Managed Agents. Your server denies a call outright when the command holds certain invisible or control characters, since those can hide text. Likely culprits are Windows line endings and non-breaking spaces that were pasted in. To get past the denial, have the agent write any such characters as escape sequences.